**Q: I'm new to C++ and my first Zoom Meeting SDK project on Windows won't compile. I've seen errors about `uint32_t`, `AudioType`, `YUVRawDataI420` and an abstract class. Where do I start?**

Three of those come from includes and one from missing methods. The quick reference in the partner-built Zoom plugin for Claude, written for SDK v6.7.2.26830, gives a fix for each:

- The `uint32_t` error is fixed by adding `#include <cstdint>` after `<windows.h>`.
- The `AudioType` error is fixed by including `meeting_audio_interface.h` before `meeting_participants_ctrl_interface.h`.
- The `YUVRawDataI420` error is fixed by including `zoom_sdk_raw_data_def.h`.
- The abstract class error is fixed by implementing all of the interface's virtual methods.

For the first one, the order looks like this:

```cpp
#include <windows.h>
#include <cstdint>
```